PDF and PowerPoint are the two export formats named for decks built with one Claude marketplace presentation connector. Besides exporting, the user may share the deck or open it in the editor. These options belong to Beautiful.ai MCP, the Beautiful.ai connector for the Beautiful.ai plugin.